**Is the `vertex` package also what I use in Go for the Anthropic-managed Claude offering on Google Cloud?**

No. In the Anthropic Go SDK, `vertex` covers Claude Models on Google Cloud (Google managed). For Claude Models on Google Cloud (Anthropic managed), import the `googlecloud` package:

```go
import "github.com/anthropics/anthropic-sdk-go/v2/googlecloud"
```

Build the client with `googlecloud.NewClient(ctx, cfg)`. The first argument is a context and the second is a `googlecloud.ClientConfig` value. This client is in beta.

To tell it which workspace to use, either fill in `WorkspaceID` on the `googlecloud.ClientConfig` or set the `ANTHROPIC_GOOGLE_CLOUD_WORKSPACE_ID` environment variable.